**Q: I've got a lot of sessions going in Claude Code's agent view, and honestly I lose track of which ones are stuck waiting for me. Can I narrow the list somehow?**

Yes. The dispatch input at the bottom of agent view, where you type new tasks, doubles as a filter box. Start it with `s:blocked` and the list shrinks as you type to everything waiting on you.

The `s:<state>` filter accepts a session state, such as `s:working`, or a group header, such as `s:ready` for the `Ready for review` group. To filter by agent instead, use `a:<name>`: `a:reviewer` shows the sessions running the agent named `reviewer`. The filter has to come at the start of the input. Agent view, opened with `claude agents`, is in research preview, so its interface may change.